**Claude Data and usage limits**

Claude Data counts toward the usage limits of your plan, just as the rest of your work with Claude does. The feature, previously called Claude Dashboards, turns plain-language questions about company data into dashboards, data stories, narrated short videos, and letters. It is available on Pro, Max, Ultra, Team, and Enterprise plans, and on each of them it draws on the plan's limits.